**Q: If I ask for a quarterly prep, the financial plan data gets pulled for that quarter too, right?**

No. In the `/pre-meeting` skill of Anthropic's Claude for Financial Advisors plugin, the plan snapshot from the planning platform (MoneyGuide, for example) has no review window. It reads the household's plan as it stands right now. When Claude dispatches the pull to a subagent, the skill has it state that fact where a window would normally go. That slot is never left blank, and it never carries the review timeframe, because a quarterly or annual label would imply a lookback that the plan snapshot doesn't have.